**`MCP::Server.new` in the MCP Ruby SDK**

`MCP::Server.new` creates a server in the Ruby SDK for the Model Context Protocol (MCP). The weather tutorial passes it four keyword arguments: `name`, `version`, `tools`, a list of tool classes, and `capabilities`, which tells clients what the server offers. Here the server is named "weather", has version "1.0.0" and registers the `GetAlerts` and `GetForecast` classes:

```ruby
server = MCP::Server.new(
  name: "weather",
  version: "1.0.0",
  tools: [GetAlerts, GetForecast],
  capabilities: { tools: {} }
)
```